**I summarize Portuguese support tickets into English with the Claude API. How can I make the language handling more dependable?**

Name both languages in the prompt. Claude can detect the target language automatically, but explicitly stating the input language and the output language improves reliability. For your job, a system prompt could read: `The user's message is a support ticket in Portuguese. Summarize it in English.` That line tells Claude what it is reading and what it should write, so neither has to be inferred from the conversation. The system prompt is the most reliable home for the instruction because it stays stable across turns. The advice isn't tied to one model: multilingual support is available on Claude Opus 5.6 and every other Claude model.